All 12 claude-for-legal plugins from Anthropic are affected when a user changes the company's name, industry, jurisdictions, practice setting or stage, because those values are kept in a shared profile. Such edits go to `~/.claude/plugins/config/claude-for-legal/company-profile.md`, and the user is to be told about their wider reach. Claude gets both instructions, where to write and what to note, from the AI Governance plugin's `/ai-governance-legal:customize` skill.